**Q: `part_revision` is typed string or null on the claude-for-manufacturing supplier-caused flag. So if it's missing, sourcing just carries on with a caveat?**

It doesn't. Although `part_revision` is nullable elsewhere, the supplier-caused flag contract marks it as required for sourcing. The consuming skill, `supplier-quote-request`, hard stops on a revision mismatch between the document library and the ERP item master. The contract calls sending a supplier the wrong revision "the classic and expensive error that skill exists to prevent." A flag that arrives from `root-cause-capa` with no revision cannot clear that check, so the skill blocks rather than degrading, where degrading would mean proceeding with a stated limitation. A flag ready for sourcing carries a value, as in the worked example:

```yaml
part_revision: "B"
```